# How to Set Up Claude's Centralized Management

Centralized management is a Claude feature that gives a company's parent organization an admin console of its own. The parent organization is the entity that stands for the company across its Claude Enterprise and Claude Platform organizations. These steps reflect the beta that Anthropic released on November 5, 2026.

## Step 1: Check eligibility

At the beta launch, not every parent organization or organization was eligible. Anthropic advised reading the setup guide before starting, so begin there.

## Step 2: Propose the parent organization admins

An eligible admin goes to admin.claude.com, the address of the parent console, and proposes the parent organization admins. This person can come from any organization under the parent.

## Step 3: Collect approvals

Eligible admins of any remaining organizations approve the proposal. Suppose a company has three eligible organizations under its parent, two on Claude Enterprise and one on Claude Platform. If an eligible admin of the Claude Platform organization makes the proposal, approval comes from eligible admins of the two Claude Enterprise organizations.

## The roles involved

The console introduces two roles:

1. parent organization owner
2. parent organization admin

The proposal in Step 2 names people for the second of these. Both roles come with the parent console and are separate from the roles inside individual organizations, since every organization under the parent keeps its own roles.